Regional endpoints on Claude Models on Google Cloud (Google managed) don't serve Claude Sonnet 5.6. Send requests for this model to a global endpoint or a multi-region endpoint instead. The change is part of migrating from Claude Sonnet 4.6, Claude Sonnet 4.5, Claude Sonnet 4 or Claude Haiku 4.5, so check which endpoint type such code calls when you switch models.